**Questions to settle before a company adopts OpenArt**

OpenArt is an AI video agent platform whose agents are powered by Claude. A company considering it for many teams can work through these questions, answered from OpenArt's Claude Marketplace listing.

*What can be managed centrally?* Four things sit in one place for a company-wide rollout: brand assets, SSO (single sign-on), admin controls and shared credits.

*Is there help beyond the software?* OpenArt's creative studio offers hands-on support. It is optional.

*Which kinds of models will teams have?* One workspace gives access to image, video, audio and 3D models, which the listing calls cutting-edge.

*Can Anthropic bill us for the Claude usage?* That depends on how your Claude Platform organization is billed. If Anthropic bills it directly, you can link the organization in OpenArt through linked billing, which is in beta. Anthropic then bills you for the Claude usage in OpenArt.

*We already have a commitment with Anthropic. Does it apply?* Under linked billing (beta), an existing Anthropic commitment can be used for that Claude usage. Paying as you go is the other option.

*What falls outside linked billing?* Two limits apply. Some credits can't be used, and any subscription that OpenArt charges is billed separately. A company with such a subscription should plan for that charge in addition to Anthropic's bill for Claude usage.